Reviewing a run in which Claude called several tools can be hard when there is little text between the calls. With Claude's latest models this can happen by default: they might skip verbal summaries following tool calls and go straight on to whatever comes next. To get a brief recap, request it explicitly with a summary instruction in the prompt:

```text
After completing a task that involves tool use, provide a quick summary of the work you've done.
```